**Is CLAUDE.md injected into Claude Code's system prompt? And does a long one get condensed?**

The answer to both is no. When a session starts, Claude Code reads the `CLAUDE.md` instruction files located at and above your working directory. It delivers them to Claude as a user message placed immediately after the system prompt, so they are not embedded inside the system prompt itself.

The content is neither summarized nor truncated, so Claude receives what you wrote in full. Files in subdirectories follow a different timing: they are loaded on demand, when Claude reads files in the subdirectory concerned.